Transport authentication is already part of an MCP tunnel on Claude Platform (a research preview feature), yet a further layer is recommended on top of it. An operator who also wants to authorize access per user at the data layer gets both benefits from one measure: configuring all upstream MCP servers, the servers the tunnel leads to, so that they require OAuth in the way the MCP authorization spec lays out.